An ERP administrator discovers that the scheduled planning export stopped refreshing three weeks ago. Quotes are still being built from the old file, and he worries about what they claim.

The quote-build skill in Anthropic's Claude for Manufacturing plugin addresses a stale export specifically. Claude is told to state the shop load, meaning the work committed on the work centres, **as of** the export's last refresh and not as current. The reason given is that a load picture from three weeks ago has missed everything booked since. Citing the plugin's shared file `absent-is-not-zero.md`, the skill calls a stale figure presented as current "the worst available outcome." A quote built on the administrator's old file should therefore tie its load figure to that last refresh, so the estimator can see how old it is.